**Handing a plugin back to its marketplace default**

Once you assign an organization-wide installation value to a Claude Enterprise plugin, it no longer takes its marketplace's default. To reverse that, remove the organization-wide setting through the Plugins API:

```
DELETE /v1/organizations/plugins/{plugin_id}/installation_settings/{target}
```

The plugin then uses the marketplace default, or `not_available` if the marketplace has none. You can confirm the outcome on the plugin object: `organization_installation_preference` shows the resolved value, and `organization_installation_preference_inherited: true` shows that it comes from the marketplace default.